Scouting is the opening step of a substantive task in the Claude API's Python orchestration mode example. While the mode is on, `claude-opus-5-6` is expected to run a few bash commands itself to look over the task. It then dispatches the Workflow tool, which hands subtasks to parallel subagents. When their reports come back, the model synthesizes them into the final answer. The scouting commands run on your machine without a sandbox, like all bash calls in this example.